**List Spend Limit Increase Requests (Claude API, beta)**

List Spend Limit Increase Requests is one of the beta organization endpoints of the Claude API. It is called with the HTTP method `GET` on the path `/v1/organizations/spend_limit_increase_requests`. The call returns the organization's spend limit increase requests, ordered with the most recent first, so the newest request sits at the start of the `data` array.

```bash
curl https://api.anthropic.com/v1/organizations/spend_limit_increase_requests \
    -H 'anthropic-version: 2026-10-21' \
    -H "Authorization: Bearer $ANTHROPIC_API_KEY"
```